**Checking how each memory tool was configured on a Bedrock agent**

To see whether a particular memory tool is switched on, and which permission rule governs it, read the response of `POST /anthropic/v1/agents`, the beta Create Agent call of Claude Managed Agents on Amazon Bedrock. For every per-tool entry that the request supplied, the on/off state comes back as the boolean `enabled` and the rule as `permission_policy` (always-allow, always-ask or auto). The tool is identified twice with one value, in `name` and in `type`. These entries make up the `configs` array of `memory_toolset_20261030`, while the toolset's resolved defaults are returned in `default_config`.